**SPIRE's default JWT-SVID lifetime**

SPIRE, the open-source reference implementation of SPIFFE, issues JWT-SVIDs (signed JWTs carrying a workload's identity) with a built-in default lifetime of 5 minutes. A workload that uses these tokens to reach the Claude API through Workload Identity Federation therefore needs continuous rotation. One way to get it is spiffe-helper, a sidecar utility that fetches a new JWT-SVID before the current one expires.